A quality assurance lead at a drug manufacturer hears a colleague suggest rolling out an off-the-shelf AI setup across the company. She doubts that an ordinary deployment was built with their industry's rules in mind, and she wonders whether an AI vendor would agree.

Anthropic takes that position on its Life sciences AI adoption index page. It names three frameworks as examples: GxP, 21 CFR Part 11 and the EU AI Act. In Anthropic's words, frameworks like these "set a compliance bar that most general-purpose AI deployments weren't designed to clear." The claim applies to most general-purpose deployments, not all of them. The same page offers The Enterprise AI Transformation Guide for Life Sciences, a playbook whose subjects include AI governance in regulated science.